After a disabled Claude API key is re-enabled, the caller gets back a description of the key. In the example 200 response, `type` reads `"api_key"` and `status` reads `"active"`, alongside `id`, `name`, `key_type`, `partial_key_hint`, the timestamps `created_at` and `expires_at`, and the nested objects `created_by`, `principal` and `scope`. This is a `BetaAPIKey` object, the return type of the beta organization API's Enable API Key endpoint, `POST /v1/organizations/api_keys/{api_key_id}/enable`.